A developer who wants to sort support tickets, build a support chatbot, filter content, condense legal documents, or create shopping and merchant agents with Claude has a dedicated production guide for each job. Those five topics (ticket routing, customer support agents, content moderation, legal summarization, and commerce agents) make up Anthropic's guides to common use cases on Claude Platform.